Customers of a spreadsheet-automation product write their own scripts, the product runs them, and some of those scripts call Claude. The developer wants each customer to pay for its own scripts' usage, and she doesn't want a script from one customer to be able to charge another.

Linked billing, a beta feature of Claude Platform, lets customers pay for Claude usage through their own Claude organization. For code that you don't fully control, such as these scripts or an agent in a sandbox, the app bills with the customer's own OAuth access token. That token can bill only that one customer. An app that bills this way needs **Offline access**, which she turns on from the app's **Permissions** tab in the Claude Console. It lets the app ask for the `offline_access` scope and receive refresh tokens, which matter because each access token expires within 1 hour.